**Stored Specimens in a Draft Protocol: Section 10.4 of the clinical-trial-protocol Skill**

The clinical-trial-protocol skill in Anthropic's anthropics/healthcare GitHub repository drafts protocols for medical device and drug trials. Its Step 4 reference file, `04-protocol-operations.md`, gives Claude line budgets for each part: 30 lines for Section 10.4, "Future Use of Stored Specimens and Data", 40 for Section 10.5, "Key Roles and Study Governance", and 50 for Section 10.6, "Safety Oversight". What the skill produces is preliminary only and does not constitute an FDA or institutional review board (IRB) determination or approval.

Section 10.4 treats future research as a separate, optional decision. Consent is gathered through its own part of the informed consent form (ICF) or through a second form. Someone may join the study and refuse future use, and the refusal has no impact on participation.

The draft then describes what future use means. Blood, tissue and other samples may be stored, coded or deidentified, for research that is unspecified at the time, which may include genetic/genomic work, biomarker discovery or other exploratory research. Academic and commercial researchers may receive the specimens. Commercial use is possible, with no financial benefit to the participant, and results are not returned unless they are clinically actionable and the IRB approves.

Storage terms must be stated. The protocol gives a duration, such as "Specimens stored for up to 15 years" or "indefinitely", and a location, either a biorepository or a sponsor facility. A participant may withdraw consent for future use at any time and have the specimens destroyed on request, although data already generated from them may be retained. Re-contact for additional studies depends on consent, and contact information is held separately from the specimens.